**The bar a patch must clear to be rendered**

For a unit to stand as `patch_written` in the Claude Security plugin for Claude Code, all three of its claims must be present and `CONFIDENT`, both `untested` and `attack_paths` must be supplied, and every listed attack path must be set aside as pre-existing and unrelated. A path of kind `opened` or `still_reachable` breaks that last condition. If any condition fails, the `patches.json` record is refused with exit code 1 and the offending field named. The check is performed by `patch_artifacts.py`.